**Opening domains for personal Claude Code environments under the unified HIPAA configuration**

In an organization with the unified HIPAA configuration applied, Claude Code cloud sessions in personal environments, including **Default**, get their domains from an organization setting that an Owner controls. Switching it on has two side effects. Previously saved values take effect again immediately and need a prompt review, and code execution in chat and Cowork can reach the same allowed domains. The setting is the **Allow network egress** toggle, found at **Organization settings > Capabilities**.